Anthropic's deployment guide for the legal industry includes an account of how Anthropic's own legal team uses Claude. The team applies Claude to accelerate its most tedious processes, and the examples given are contract redlining and marketing content reviews. Anthropic introduced the guide on May 15, 2026, through its article "Deploying Claude across the legal industry."